Task budgets are a beta feature of Claude Platform. A task budget tells Claude how many tokens it has for a full agentic loop, counting thinking, tool calls, tool results and output, so that the model can pace its work. The feature is limited in two ways. It works only on select models, such as Claude Opus 5.5 and Claude Sonnet 5.6, and it is reached only through the Messages API. Requests that set a task budget carry the beta header `task-budgets-2026-03-13`.